**Log filter needed: what naming pattern identifies events about dynamic workflow runs in Claude Managed Agents?**

Match on the prefix `workflow_run.`. Events that concern dynamic workflow runs have names of the form `workflow_run.*`, where the asterisk stands for the remainder of the event name. A dynamic workflow run is the background job in which an agent runs many agents in phases.

That prefix distinguishes them from other event names in Claude Managed Agents, such as `agent.tool_use` or the `span.outcome_evaluation_*` family used for outcomes. The primary way to receive a session's output in real time is `GET /v1/sessions/{id}/events/stream`. Keep in mind that this SSE stream has no replay if the connection drops.